"I added it to their role, and they still don't have it." Priya, a workspace administrator at an architecture firm, had attached Claude for Microsoft 365 to the role used by the project managers' group, yet no project manager could use it.

In Claude Enterprise, two layers decide whether a group can use a surface (a place where members use Claude), and both must allow it. One is the role grant, which Priya had made. The other is the organization-wide toggle, an on/off switch that each surface has for the whole organization. That toggle is the ceiling: when it is off, nobody has the surface, regardless of what their role allows.

Priya found the organization-wide toggle for Claude for Microsoft 365 still off. After she turned it on, both layers allowed the surface, and the grant on the project managers' role took effect.